**Q: I thought Managed Agents memory was always a live mount. Is that what shows up in my self-hosted sandbox too?**

Only cloud environments get the live mount. There, Anthropic mounts each Claude Managed Agents memory store as a live FUSE filesystem.

On a self-hosted environment, your SDK worker materializes the store: it downloads a working copy into the sandbox and keeps it synced. That worker is `EnvironmentWorker`, either running its loop or through its single-item method, named `handle_item()` in Python, `handleItem()` in TypeScript and `HandleItem()` in Go. Sync runs on an interval, so another running session sees a self-hosted session's change only after both have synced. Self-hosted memory stores are unavailable on Claude Platform on AWS and Claude Models on Google Cloud (Anthropic managed).